**Q: When Claude's browser use tool gives me several calls at once, can I reorder them, say cheapest first?**

Keep the order exactly as it appears. A turn from the Claude API's browser toolset (`browser_toolset_20260801`) may hold one `tool_use` block or several, and several form a batch action. A typical batch is `left_click`, `type`, `key`: click a search box, enter the query, press Enter. Later calls usually depend on earlier ones, so pressing Enter before typing would submit the wrong thing. Your executor, the code that drives the browser, should loop over every `tool_use` block in `response.content`, never assume there's exactly one, and run them one after another. The response shape matches parallel tool use, but these blocks run sequentially, not concurrently.